An onboarding coordinator at a software consultancy suspects that new hires use the company's AI coding tool differently from veterans. She also wonders whether newcomers improve over their first few months.

The Claude Code ROI guide, in Anthropic's claude-code-monitoring-guide repository, suggests starting from each developer's tool acceptance rate, which is accepted `claude_code.code_edit_tool.decision` events divided by all such decisions. Its pseudocode correlates those rates with experience categories (junior, mid, senior) and then tracks progression over the onboarding timeline in a 90-day window grouped by experience level:

```
correlate(developerExperienceCategory, acceptanceRates)

timeSeriesAnalysis(acceptanceRates, timeWindow=90d, groupBy=experienceLevel)
```

The approach has a precondition: it assumes that developer tenure data is already available in the organization's analytics platform. The coordinator would need that data before the correlation can run.